Most of the 300 test questions for a Claude-powered board-game rules assistant score the same on every repetition, and paying to rerun them all each round bothers the publisher. A developer suggests deleting cases at random.

An eval hill-climb, which reruns a fixed eval after each change to the app, has a more deliberate lever: trimming to the discriminating cases. It works in three steps:

1. Rank the cases by cross-rep variance, meaning how much each result varied across repetitions in the baseline run.
2. Keep the top K cases and run that same set in every round.
3. At the end, run the full set on both the baseline and the winning configuration to confirm the result.

The trim is offered to the publisher openly as a budget choice, because the set is never silently reduced to fit.